**Unlisted public names, leaking behavior changes and CLAUDE.md breaches**

Suppose a pull request to the Anthropic SDK for PHP alters behavior even when its feature is turned off, or introduces a public name, parameter or option missing from its description. Either case is reported at the "Important" level. So is code that breaks a rule in the repository's `CLAUDE.md`, where the report has to quote that rule. All three instructions come from `REVIEW.md`, the code review file in the anthropics/anthropic-sdk-php GitHub repository.